A developer at a bicycle retailer pasted the whole returns policy, warranty rules and parts catalog into one instruction file for Claude. Even a quick question about returns brings all of that text into the conversation.

Agent Skills handle this through progressive disclosure, meaning Claude reads detailed material only when a task requires it. In this design the `SKILL.md` file acts as an overview that directs Claude to other files, much like the table of contents in an onboarding guide. It matters because every token of a loaded `SKILL.md` competes with conversation history and other context.

He can cut the main file down to pointers:

```markdown
**Returns**: See [returns.md](returns.md)
**Warranty**: See [warranty.md](warranty.md)
**Parts**: See [parts.md](parts.md)
```

A returns question then needs only the overview and `returns.md`.